**User-created skills** is an organization setting on Claude Team and Enterprise plans that an owner can turn off, and doing so removes the option to create or upload a skill. On Enterprise plans with custom roles, the option can also be missing because your role doesn't include the **Create skills** capability. In either case you can still enable and use skills your owner has provisioned. Contact the owner if you need to create your own.